Some questions to a drone-mapping company's engineering bot involve no editing at all: queue or polling, and what might break in a storage migration. The team wants a stronger model's view on those, but not on "what is 512 times 48?"

The beta advisor tool (`advisor_20260301`) fits: an executor model consults a higher-intelligence advisor model. Anthropic's Claude Haiku 4.5 coding block and its Opus checkpoint block both cover file-free judgment calls. The Opus wording:

```text
Call advisor for design, architecture, and risk questions where you won't touch a file. If your response would be analysis or a recommendation with no other tool calls, call advisor first. That judgment call is exactly where a second opinion is highest-value. (This does not apply to simple factual lookups or arithmetic; those you answer directly.)
```

The parenthetical exemption appears only in the Opus version. Use the Haiku block for predominantly coding or write-task workloads, and add the Opus block only after observing missed consults.